**Review prompts for configuration changes to a Claude Fable 5.2 agent**

Some changes look like harmless configuration and still affect reasoning. Claude Fable 5.2 has preserved thinking: the Claude API checks replayed `thinking` blocks against the `system` prompt, `tools` and prior messages. Reviewers should raise these points.

*The change adds a custom summary prompt.* Ask which kind of server-side compaction receives it. The `instructions` parameter carries your prompt, and threshold compaction on a model with preserved thinking then summarizes without seeing the earlier thinking. On-demand compaction (beta `compact-2026-09-04`; confirm model and platform support) has a summarizer that reads it regardless.

*The change names a different summarizing model.* Only an on-demand compaction request can do that, and the model must be a supported one. Threshold compaction summarizes with the request's own model. Ask whether the new model has preserved thinking, because kept turns hold valid thinking only while all compaction requests since that thinking was written ran on such a model.

*The change edits a tool's definition but keeps its name, or adds a connector that re-lists tools.* Ask whether the `inline-tools-2026-09-15` beta is in use. It supplies the append-only form for those two cases and for tools learned mid-session. The author should show that the platform pages list it as available.

*The change touches transcript storage in a harness that keeps a verbatim tail after client-side compaction.* Ask whether the bytes sent are identical on every later request and after a restart. Stripping thinking from assistant turns older than the compaction boundary should follow deterministically from the stored compacted transcript. A store that still holds the thinking needs a recorded marker.